A game studio has hired a sound designer, and the person who runs onboarding wants her automation to place the newcomer in the audio team's group in Claude Enterprise. The Claude platform's organization API does this through Add RBAC Group Member, which adds a User to an RBAC Group:

```
POST /v1/organizations/rbac_groups/{rbac_group_id}/members
```

The audio group's ID takes the place of `{rbac_group_id}`. Before relying on the automation, she needs to know how that group was made. If an identity provider provisioned it, its source type is `"scim"`, and the membership of `"scim"` groups cannot be modified via the API. In that case this `POST` request cannot be used to put the sound designer in the group.